**A Windows script that cannot find its Claude sign-in**

A Windows developer signs in with the Claude API's CLI from a Linux shell, launches a script from outside that environment, and the script has no sign-in to use. The fix is to run the code in the same place the sign-in happened. That place is Windows Subsystem for Linux (WSL), where Windows users can install the `ant` CLI with the curl command:

```bash
curl -fsSL https://platform.claude.com/install/ant.sh | sh
```